**Dr. Peter McCaffrey comes up a lot in the Qualified Health story. Is his role limited to UTMB, and what does he see as the bigger point of all this?**

His role reaches further. McCaffrey is Chief Digital and AI Officer at the University of Texas Medical Branch (UTMB), and he also chairs AI work across all University of Texas System health institutions. According to Anthropic's customer story on the Claude-powered screening work with Qualified Health, the UT System views itself as responsible for all Texans across the state's geographic, medical, and socioeconomic diversity. McCaffrey put his view of the effort this way: "Being able to scale that intelligence, that clinical reasoning, to everyone, everywhere is a really inherent social good."